At a furniture supplier that bids on Chilean public tenders, the person who administers the company's account wants to add a new tag for school contracts and remove an old one nobody uses.

In the Masnet plugin for Claude, that request belongs to the `masnet-configuracion` skill. It proposes changes to the company's configuration in Masnet, and it is meant for moments when an administrator asks to create, change or remove something in Configuración, Masnet's settings area, such as tags (etiquetas). The condition is firm: it works only with an Administración connection, meaning an administration connection. A colleague connected without Administración could not use it for this. With that connection in place, the administrator asks for the new tag and the removal, and the skill proposes those changes.